**Q: A colleague told me the PlanetScale connector for Claude can change data as well as read it, and that reads and writes go through different tools. Is she right?**

She is right on both points. The PlanetScale connector in the Claude marketplace has two separate query tools:

- `planetscale_execute_read_query` runs read queries.
- `planetscale_execute_write_query` runs write queries.

Because a write tool is included, the connector is not read-only. These are the only two tools in the listing whose names contain `execute`. The other 13 list, get or search things such as organizations, databases, branches, schema, Insights data, invoices and documentation. The connector as a whole is described as giving authenticated access to a user's Postgres and MySQL databases on PlanetScale.